**Q: A colleague told me that a typical agent system prompt should run somewhere between one and two thousand words. Does that match what the plugin-dev plugin recommends?**

Yes, your colleague has it right. The length guidelines in plugin-dev's system prompt design guide (`system-prompt-design.md`) size a "Standard Agent" at about 1,000-2,000 words. A prompt of that size should contain a detailed role and expertise, 5-8 responsibilities, 8-12 process steps, quality standards, an output format and 3-5 edge cases. This is the middle of three tiers in the guide, sitting between the minimum viable agent at about 500 words and the comprehensive agent at about 2,000-5,000 words.